A vendor of help-desk software deploys its Claude integration in whichever cloud each customer already uses. The team tuned token spending on the Claude API and wants to know whether the same control is production-ready on the other clouds.

That control is the effort parameter, which sets how many tokens Claude spends on a response. Its status is stable on each of these platforms:

- Claude API
- Amazon Bedrock
- Amazon Bedrock (bedrock-runtime)
- Claude Platform on AWS
- Claude Models on Google Cloud (Anthropic managed)
- Claude Models on Google Cloud (Google managed)
- Microsoft Foundry

In the Messages API the field is `output_config.effort`, with a level such as `medium` as its value. The vendor can rely on effort for its AWS, Google Cloud and Microsoft customers alike, provided the chosen model supports it. Effort is also ZDR eligible, although restrictions apply to Covered Models.